**How can I keep a prompt-injected agent from calling out to arbitrary hosts?**

My worry is that someone hijacks my Claude Agent SDK agent's instructions and it starts sending requests wherever it's told. Is there a reference setup that blocks this at the network level?

**Answer:** Yes. The Kubernetes tier (tier 3) of the Claude Cookbook recipe "Hosting your agent" includes egress lockdown, which restricts the outbound traffic of the agent's pods. It combines two pieces: a Kubernetes NetworkPolicy and an allowlisting proxy. With both in place, an agent that has been prompt-injected can reach `api.anthropic.com` and nothing else.

This control is part of the Kubernetes tier specifically. The recipe names the need for network-level egress control as one of the reasons to move up from its Modal tier. The manifests are in the recipe's `hosting/kubernetes/` directory.